**The `/scaffold-commerce-agent` hand-off**

`/scaffold-commerce-agent` (commerce-builder plugin, anthropics/commerce-agents) finishes by printing what to do next. The developer commits the scaffold with its decision record, confirms that `requirements.txt` pins the packages at the recorded ref or vendors them, and wires the stubs, session store, and checkout handoff left as TODOs. The list continues with `/add-commerce-flow` using `search-discovery` or `performance-insights`, then `/author-commerce-evals` once a flow works. Its last item is to read the reference's `docs/deployment.md` and `docs/safety.md` before exposing the agent.